**Two developers, one wish to spend less**

Both want a cheaper Claude app, but only one has an eval. The developer without one can work through a checklist of cost optimizations. The other is iterating in measured rounds and needs more structure: an order in which to search the levers, adoption gates registered in advance, and cost-specific rules for stopping. The `/claude-api` skill supplies both resources. Its cost-optimization checklist serves the no-eval case, while its cost hill-climb guide governs inside the `/claude-api hillclimb` loop.